Every morning, a firmware developer logs on to her Windows virtual desktop and finds Claude Desktop acting as if it were freshly installed. She has taken to keeping her server details in a text file so that she can retype them.

This pattern appears when the virtual desktop doesn't persist `Claude-Data`, `Claude-3p`, and `Packages\Claude_pzs8sxrjxfjjc` under `%LOCALAPPDATA%`. Without those folders, Desktop's data is lost at each Windows sign-in. Users sign in to their Claude account again, their list of local and SSH sessions is gone, and they re-add their own SSH connections. Desktop also can't rejoin a task that's still running on a remote machine.

Her IT team fixes it by persisting all three folders, using a profile container or similar tool if roaming profiles are in place.